**Fixing a `TypeError` on a schema dictionary in Python**

A `TypeError` raised when passing a JSON schema dictionary for Claude structured outputs points to this argument in the Anthropic Python SDK (v1.0 and later):

```python
output_format={...}
```

The remedy is to supply the schema through `output_config`. Code built on Pydantic needs no edit: calls to `stream()` or `parse()` with `output_format=Model`, where `Model` is a Pydantic class, remain valid without a beta header. The SDK puts that model into the request as `output_config` on the caller's behalf.